`status` on a session response (`Status` in C# and Go) stops being a string while the session's agent is paused on a self-hosted Claude Managed Agents server. For every session that hasn't ended, it is an object resembling the agent's own status object. Five SDKs can throw an error when your code reads the field in that form: C#, Java, PHP, Ruby, and Rust.